**The Filevine Plugin for Claude: How the Connection Works**

Filevine appears in the Claude marketplace as a plugin, at claude.com/marketplace/plugins/filevine-api. Its listing states the purpose in one line: "Connect Claude to Filevine through the Filevine API to securely access and work with Filevine data and functionality." The integration itself is called the Filevine API Connector.

Three parts make up the arrangement. Claude is where the user works. The Filevine API is the interface underneath, and the connector uses it for Filevine operations. Between them sits an MCP server, which is the means by which the connector gives Claude access to the Filevine API. With these parts in place, a user can interact with Filevine directly from Claude.

The data within reach covers several kinds of Filevine record. According to the listing, the connector is used to retrieve and work with projects, contacts, documents, notes and tasks, along with other supported Filevine resources and workflows. The named categories are examples, and the wider set is bounded by the word "supported".

Two conditions shape what Claude can do through the connector. The first concerns operations: Claude can perform the Filevine API operations that are supported. The second concerns the person: the connector respects the permissions and access available to the connected user. Both conditions hold together, so Claude works with Filevine data through supported operations and within the access that the connected user has.